Which header authenticates a Claude API request depends on the type of credential in hand. A developer who logged in with the `ant` CLI (`ant auth login`) has an access token and sends it as `Authorization: Bearer <token>`. Someone using an API key has a different header, one meant only for API keys: `x-api-key`. Putting the CLI's access token there is the wrong placement.